**An omitted `thinking` field: Sonnet 4.6 versus Sonnet 5**

The `thinking` field in a Claude API request controls whether the model thinks before answering, and leaving it out means different things on two models. Claude Sonnet 4.6 handled such a request with no thinking. Claude Sonnet 5 handles it with adaptive thinking switched on. The difference affects sizing, because `max_tokens` is a hard ceiling on thinking plus response text. Any workload that ran without thinking on Claude Sonnet 4.6 needs its `max_tokens` value reviewed as part of the move.